**`inference_data_privacy.safeguards_storage`**

`inference_data_privacy.safeguards_storage` is the Admin API workspace field that attaches an activated Google Cloud Storage bucket under Enterprise Frontier Safeguards (beta). It matches **Sealed Safety Data storage** in the Claude Console. Send `POST /v1/organizations/workspaces/{workspace_id}` with type `external` and the `id` of the External Storage, Anthropic's record of the bucket, whose status then becomes `active`. In the Python SDK:

```python
client = anthropic.Anthropic()

workspace = client.beta.organization.workspaces.update(
    "wrkspc_01AbCdEfGhJkLmNpQrStUvWx",
    inference_data_privacy={
        "safeguards_storage": {
            "type": "external",
            "external_storage_id": "estrg_01SDCCSbTxrXDpWc1phhtcfK",
        },
        "human_review": {"type": "disabled"},
    },
    betas=["efs-2026-10-01"],
)
```